For offline tests, the developer of a furniture-assembly help bot is writing a fake server that stands in for the endpoints managing the bot's uploaded instruction packages. Out of habit he stubbed five HTTP verbs, and he wonders which stubs real traffic will reach.

Three are enough. Claude Platform's Skills API, which manages skills (instruction packages for Claude Managed Agents) and their versions, has eight operations spread over three methods:

- `POST`, two creates: `/v1/skills` and `/v1/skills/{id}/versions`.
- `GET`, four reads: `/v1/skills`, `/v1/skills/{id}`, `/v1/skills/{id}/versions` and `/v1/skills/{id}/versions/{version}`.
- `DELETE`, two removals: `/v1/skills/{id}` and `/v1/skills/{id}/versions/{version}`.

None of the eight uses `PUT` or `PATCH`. The test for revising the assembly instructions should expect a `POST` to the skill's versions path, which is the Create Version operation.